Three failed planning attempts end the rounds and send the run on to the proof tail, the closing steps that draft the proof, unless the run directory has no summary.md and not a single .answer.md or .partial.md file, in which case the session stops and reports. Before that point, a rejected plan is tried again, and the judge's brief opens with the correction that the script supplied. In the `/math-proof:siege` skill of Claude Code's math-proof plugin, ledger.py announces the two outcomes as `TAIL: <reason>` and `RETRY: <correction>`.